**We have two teams sharing one self-hosted Claude Managed Agents server, with vault credentials going to our secret manager. I assumed each team's secrets were walled off in there. Are they?**

They aren't. The server reaches the secret manager with a single identity, and that identity reads everything under the prefix, the name prefix that you reserve for the server in its `secret_store` settings.

When two groups must be unable to reach each other's credentials, run a separate deployment for each group. Every deployment then gets its own identity and its own prefix or key vault. On Azure Key Vault, use a dedicated key vault per deployment, since an Azure role covers a whole vault and can't be confined to a prefix.